Which workspaces send their spans to a given Anthropic telemetry destination? Each destination belongs to an organization and covers some set of that organization's workspaces. The Anthropic Terraform provider reports this coverage through three read-only nested attributes named `all`, `exclude` and `include`. They are grouped under the `workspaces` block of the `anthropic_beta_telemetry_destination` data source, which describes an OpenTelemetry OTLP/HTTP destination.